**Holding users on a release and crediting a Claude Code plugin's maker**

A plugin author who wants users kept on one release until the author changes the value can write something like `"version": "1.0.0"` in the manifest, `plugin.json`. Claude Code doesn't demand this, since `version` is an optional field. Credit is handled by an object that must contain `name` and can optionally add `email` and `url`, for example `"author": {"name": "Your Name"}`. That object is the manifest's `author` field.